Auto is a model router for Claude Enterprise that Anthropic announced in beta on December 14, 2026. A model router is a feature that decides which model handles a conversation, and Auto does this inside the unified Claude experience. Admins are the people who can turn it on, and only at eligible Claude Enterprise organizations. Eligibility is limited: not every organization qualifies for the beta.